`join_retry_attempts`, `join_retry_interval_ms`, `reconnect_max_attempts` and `reconnect_base_delay_ms` are the four tunable retry parameters listed in the Linux Meeting SDK bot guide of the partner-built Zoom plugin in anthropics/knowledge-work-plugins. Their defaults are 5, 60000 (1 minute), 3 and 2000 (2 seconds), in that order. The first pair controls how the bot retries joining a Zoom meeting, and the second pair controls reconnection after a mid-meeting network failure.

```cpp
int join_retry_attempts = 5;
int join_retry_interval_ms = 60000;
int reconnect_max_attempts = 3;
int reconnect_base_delay_ms = 2000;
```